**The Slack page in Claude Tag settings**

The **Slack** page in Claude Tag settings is where an organization's Slack defaults are changed. It is part of claude.ai, and the Claude Tag API doesn't take over that job. Connecting or disconnecting a Slack workspace or an Enterprise Grid stays in claude.ai too. These are among the tasks left out of the API, even though the API, a beta for Claude Enterprise organizations only, is what manages Claude Tag in Slack programmatically.